A developer's monitoring job treats every missing setting as false, and this morning it flagged an attribution option as switched off for one organization. Before raising an alarm, she checks where her credentials came from. The job reads the Claude Compliance API's effective organization settings at `GET /v1/compliance/organizations/{organization_id}/settings`, and the entry in question is `smart_reports_attribution_enabled`. This setting can be omitted when the API key used for the request was not created in the requested organization, and its absence does not mean it is off. The fix in her job is to record a missing `smart_reports_attribution_enabled` as unknown instead of false, and to note whether the key was created in the organization being queried.